**Q: What chart forms does the initiating-coverage skill suggest for the valuation football field, bridges and peer positioning? I've done plenty of sell-side work and just want to match its conventions.**

The chart-type guide in Task 4 (Chart Generation) of the initiating-coverage skill in anthropics/financial-services pairs them like this. Horizontal bar charts handle the valuation football field, which is one of the four mandatory charts, and also peer rankings. Waterfall charts are for revenue bridges, margin analysis and the DCF (discounted cash flow) build-up. Scatter or bubble charts show growth vs. valuation and competitive positioning. A 2×2 matrix suits competitive positioning and the product portfolio. Competitive positioning appears under two types, so the guide lists both a scatter/bubble chart and a 2×2 matrix for it.